**Discovery call notes: matching a client's wish list to Claude administration APIs**

*Client setup.* Staff use claude.ai on the Team plan. Engineering separately has a Claude Console organization. The client asked what it can automate.

*Eligibility.* The Admin API, which manages an organization programmatically, is offered to Claude Console and Claude Enterprise organizations. The Team plan organization is excluded. The client can still use the Admin API with its Console organization, so that is the scope of the engagement.

*Wish 1: manage groups and read custom roles.* Not possible today. Groups and custom-role reads are Enterprise-only, as are Claude Academy enrollments, the Spend Limits API and the Plugins API.

*Wish 2: manage Claude Code settings through an API.* The Claude Code Managed Settings API is Enterprise-only and in beta. The Claude Tag API and the project tag endpoints share both conditions.

*Wish 3: see how developers are taking up Claude Code.* The Claude Code Analytics API is the one built for monitoring adoption and developer productivity.

*Wish 4: pull a history of organization activity.* Audit and activity data comes from the Compliance API. The client planned to reuse a Console Admin API key, which reaches only part of that API, so key types need comparing first. They also asked about Claude Platform on AWS: there, the Compliance API setting is read with get and changed with update on `/v1/organizations/compliance_settings`.

*Wish 5: be notified about enforcement.* Organization webhooks deliver events about enforcement actions on the organization's user profiles to endpoints the client registers.

*Follow-up.* Wishes 1 and 2 depend on having a Claude Enterprise organization.